# Architecture Decision Record: Who Handles `retries_exhausted`?

**Context.** Our Python service follows Claude Managed Agents sessions (beta) in which the agent starts workflow runs, the background executions of agent-written multi-agent programs. `open_runs` holds runs created but not yet ended. The loop's exits currently look like this:

```python
case "session.status_idle":
    stop_reason = event.stop_reason
    match stop_reason.type:
        case "end_turn":
            if not open_runs:
                break
        case "requires_action":
            pass
        case _:
            print(f"Session idle: {stop_reason.type}")
            break
case "session.status_terminated":
    break
```

`end_turn` exits only with no run open, `requires_action` keeps reading, and termination always exits. The wildcard prints and exits on everything else, such as `budget_reached`, `refusal`, and `retries_exhausted`, leaving those to our own code.

**Problem.** `retries_exhausted` reports a failed agent turn. Either the retries for an error were used up, or the error was one that can't be retried; a billing failure is an example. It is not always final. A run might still be running when the idle arrives. And when a run has ended without the agent having read its result, the server begins a new turn unprompted and the session goes `running` again. The wildcard quits even when that turn is about to start.

**Decision.** We give `retries_exhausted` its own case, which keeps the stream open.

- When the session returns to `running`, the loop waits for the next idle and judges that one.
- When the session stays idle, the service surfaces the `session.error` that came before the idle so that an operator can fix the cause. Once it is fixed, the operator either sends a `user.message` or has the service read each run's `result` directly.

**Consequences.** The loop must now retain the latest `session.error`. The wildcard remains for the other stop reasons, which still need their own handlers.